**What redaction doesn't cover**

Redaction in Claude Code's self-hosted Agent Proxy masks values in the checks sent to Anthropic, and it leaves the values in a forwarded request as they were. As a result, in a request to one of Anthropic's own hosts, the real values of whatever you redact still reach Anthropic or the provider that serves the site. The two redact settings, `SELF_HOSTED_AGENT_PROXY_REDACT_HEADERS` and `SELF_HOSTED_AGENT_PROXY_REDACT_QUERY_KEYS`, also don't apply to request paths or to the GitHub traffic the proxy relays, which goes to Anthropic with its values.